# Troubleshooting: `@Claude` posts a notice or stays silent in a Slack channel

**Symptom.** Your Slack workspace is paired with your Claude organization, but mentioning `@Claude` in a channel produces a notice or nothing, never an answer.

**Likely cause.** The channel or its workspace is still on Legacy, meaning the earlier Claude in Slack, which is retired. The **Claude Tag version** setting shows it as **Legacy (disabled)**. Claude Tag, the current version of the app, appears as **New**.

**Fix.** An admin goes to **Claude's access > Channels** (`claude.ai/admin-settings/claude-tag?access=channels`), opens the affected workspace or channel, selects the **Advanced** tab and changes **Claude Tag version** to **New**.

**If the channel is set to Inherit.** **Inherit** depends on the levels above the channel: it works only when the workspace, or the **Slack** page above the workspace, is set to **New**. For an inheriting channel, set **New** on the **Advanced** tab of the workspace's page.

**Can the change be reversed?** No. The setting doesn't allow a workspace or channel to be switched to **Legacy (disabled)**.

**Cases this entry doesn't fix**

- In a workspace that no organization has paired, people who mention or message `@Claude` get a reply that the workspace isn't set up for Claude Tag. The workspace needs pairing through setup at `claude.ai/admin-settings/claude-tag`.
- On Enterprise Grid, an earlier install can lose its connection and stop responding in every workspace. That calls for a reinstall that refreshes the app without uninstalling it, then `@Claude connect` again and pairing with the new code.
- A Team plan organization with the single **Respond in channels** switch has no **Claude Tag version** controls.